Fraud by senior management points to a material weakness in internal control whatever its magnitude. So does restating previously issued financial statements to fix a material error, or an auditor finding a material misstatement that the company's own controls would have missed. Two further signs are an audit committee whose oversight of financial reporting is ineffective, and a deficient pervasive control, either entity-level or an IT general control, that affects multiple processes. These five indicators come from audit-support, the SOX 404 skill in the finance plugin of Anthropic's knowledge-work-plugins repository.